**The `org:admin` access token**

An access token with the `org:admin` scope authorizes the Admin API requests that set up customer-owned storage for Enterprise Frontier Safeguards (beta). Every setup request needs it, and the account that the token belongs to must hold the admin role. The token is short-lived. Once a request comes back with a 401 error, obtain a new token before continuing with the setup of your Amazon S3 bucket.